**Q: If a pattern holds up to n=3, is that enough small-case testing by the math-olympiad plugin's standards?**

A: No. The solver heuristics file in Anthropic's math-olympiad plugin warns that cases with n≤3 may be degenerate, and it tells solver subagents to test past the first nontrivial case. The warning is attached to Pólya's "specialize" move, which means solving particular small instances when the general problem won't yield. The file suggests working n=3, n=4 and n=5 by hand, on the grounds that "The pattern is often the proof." So n=3 is where the hand computation starts, and n=4 and n=5 are part of the same exercise.